**Brand colors, type and logos in designs and decks**

Getting Claude to use a brand's logos, colors and type in a design or slide deck is possible in third-party (3P) deployments of Claude Desktop through two routes. A person can add a design system of their own in Settings. To reach everyone, an organization names its design system plugins in `artifactsDesignSystemPlugins`. This beta addition to Design and Slides, called design systems, shipped on 2026-11-24 in v7.37095.0.